**Is it worth customizing the Small Business plugin? What changes if I do?**

Customizing the Claude for Small Business plugin tailors each skill to how your business runs. The weekly overview from `/monday-brief` leads with what matters most to you. The month-end reconciliation in `/close-month` follows your category conventions and the flags you care about. And `/plan-payroll`, which forecasts 30 days of cash and drafts overdue reminders, knows your team and how each customer pays. One way to adjust a skill is to correct it, ask Claude to add the change to the plugin, and save the plugin again when Claude shows the updated version.